Thirty days is the window in which, as of Claude Code 2.1.290, a warning is logged ahead of the expiry of the certificate shown to the identity provider. A separate addition in that version lets someone reject a pending sign-in so the waiting terminal stops in a matter of seconds, using a Deny button on the sign-in approval page. Both changes belong to the Claude apps gateway.